Three outside services take part in building the tech news chatbot: Hugging Face hosts the dataset files, VoyageAI supplies the embedding models, and Claude generates the responses. Each one calls for its own credential, so a reader should have a Hugging Face access token, a VoyageAI API key and a Claude API key ready before starting. These are the stated requirements of the Python notebook on retrieval-augmented generation (RAG) with MongoDB, published in the Claude Cookbook on March 6, 2024.